**Does the Terraform provider for Claude Tag bypass the API?**

*Question: I figured Anthropic's Terraform provider had its own backend for Claude Tag, so the API's availability limits wouldn't apply. Correct?*

No. The provider's `anthropic_beta_claude_tag_*` resources call the Claude Tag API on your behalf, so the API's conditions apply. The Claude Tag API is in beta, under the beta header `experimental-claude-tag-2026-10-21`, and only Claude Enterprise organizations can use it.

What Terraform adds is a workflow. Terraform manages systems from configuration files, so a change to how Claude behaves in Slack becomes an edit to a file. That edit then passes through the same review that your infrastructure changes get.